**League: Claude Enterprise at a regulated healthcare software company**

League is a medium-sized healthcare company in North America. For almost 12 years it has built software for health plans and providers, an industry in which new tools typically wait weeks to get off the ground. Anthropic's customer Q&A with League reports that roughly 98% of the company's code is AI-authored.

The same Q&A gives two figures for the rollout. The 12-year-old regulated company went company-wide on Claude Enterprise in under a quarter, and Claude adoption reached 98%, up from 80% when the company-wide rollout began. The two 98% figures measure different things: one is the share of code that AI authors, and the other is adoption of Claude.

CEO and Co-founder Dan Galperin explained the choice of Claude in terms of breadth. What Anthropic has built, he said, covers the whole arc of work in healthcare tech end to end: research, brainstorming, execution, validation, design, security and more. It is also connected using MCP to the dozens of other tools that League uses every day. In his words, League's engineers "spend their time on harder problems now because we trust Claude with the execution."

On regulation, Galperin said that security is the first question on everything League does. Anthropic's controls, by his account, let League tier model access, manage which connectors are available and to whom, and set the boundaries it needs. He described Claude Security as excellent, rated the spend and usage transparency the best League has seen in this market, and said that Anthropic already understands what it takes to operate in a regulated industry.